A hand-edited list in a trivia game's repository records which Claude models may keep talking while a slow fact lookup finishes. Someone has to remember to edit it whenever the team tries a different model.

On the Claude API, code can ask directly. The capability is async tools on the Messages API, launched December 9, 2026, in which the application answers a slow tool call at once with a `tool_result` block whose `status` is `"running"` and sends the result later. Support depended on both the platform and the model. For a model on the Claude API, the game reads `capabilities.async_tools.supported` from the Models API and uses the async pattern only when that value shows support.

That check was described for the Claude API, so a deployment on another platform has to confirm that platform's support separately. The SDK types for async tools required updating to the latest SDK version.